**Q: We're still on a 4.x Claude model. Do I have to upgrade to the 5 series before I can use programmatic tool calling?**

Not necessarily; it depends on which 4.x model you run. Five of them support programmatic tool calling, the feature that lets Claude call your tools from code in a code execution container: Claude Opus 4.8, Opus 4.7, Opus 4.6, Opus 4.5, and Claude Sonnet 4.6. All five work through the Messages API on the Claude API, Claude Platform on AWS, Claude Models on Google Cloud (Anthropic managed), and Microsoft Foundry (hosted on Anthropic).

If yours isn't among those five, pick a supported model. Claude Haiku 4.5, for example, accepts the required `code_execution_20260120` or later tool versions but doesn't support the feature.